**Q: I inherited a Claude chatbot written in Python that streams with `event_handler`. After I bumped the Anthropic SDK, streaming stopped working. What happened?**

The `event_handler` streaming API no longer exists in the Anthropic Python SDK. Version 0.27.0 (2024-05-30) refactored both message streaming and tool streaming to an event iterator structure, in which your code iterates over the stream's events. Version 0.28.0, released the same day, removed the old `event_handler` API as a breaking change. The chatbot's streaming code has to be rewritten for the event iterator structure to run on 0.28.0 or later. If it also streams beta messages, the streaming helpers for those were added in version 0.43.0 (2025-01-14).